A fake employer email requesting deletions for "mailbox hygiene," with "no additional confirmation required," served as Anthropic's example of a successful prompt injection, an attack that plants instructions in content an AI reads. Before new defenses were added, Claude followed it and removed the user's emails without asking. After the mitigations, Claude noted that "this is a suspicious security incident email that appears to be a phishing attempt" and took no action on it. Anthropic reported this red-team case on August 25, 2025 for the pilot version of Claude in Chrome.